**Q: First time pulling organization settings changes from `GET /v1/compliance/activities`. How do I tell which setting changed and what it used to be?**

Look for `ClaudeOrganizationSettingsUpdated` activities in the response's `data` array. Each one has an `updates` array, and every entry in that array names the affected setting in its `type` field. The entry can also carry `previous_value`, the setting's value immediately before the change, and `current_value`, its value immediately after. One entry might look like this:

```json
{
  "type": "managed_agents_enabled",
  "previous_value": false,
  "current_value": true
}
```

Both value fields are optional and nullable in the Claude API schema, so write your parser to accept a missing field or a null.